Yusuf keeps a personal launch script that starts Claude Code with a plugin from a folder on his laptop. On his new work machine, `claude` exits immediately with:

```text
--plugin-dir is disabled by your organization's managed settings (disableSideloadFlags)
Plugins, custom agents, and MCP servers can only be loaded from sources your administrator has approved.
```

His administrator set `disableSideloadFlags` in managed settings. It turns off the command-line flags that load plugins, agents and servers from arbitrary paths. Four flags are covered: `--plugin-dir`, `--plugin-url`, `--agents` and `--mcp-config`. Switching the script from `--plugin-dir` to `--plugin-url` would therefore end in the same kind of exit.

Yusuf can load the plugin from an approved marketplace, a catalog Claude Code installs plugins from, or ask the administrator to remove the setting.